The Escalation section of the On-Call Kit's fictional example `test-failures.md`, published by Anthropic, separates two severities. Broad failures that block merges are a page-severity incident per `ONCALL.md`. A single-test flake gets a business-hours ping to the owning team and no page. The section expects filter or config reverts to resolve in about 30 minutes. If the executed count hasn't recovered by then, the hypothesis is wrong, and triage goes back to the first checks with the skip-set ruled in rather than out.